**Remedies for `schema_compilation_rate_limit_exceeded`**

`schema_compilation_rate_limit_exceeded` is an error code on a Claude API 429 that relates to structured outputs, where a request supplies a JSON output schema. It says that your organization has used up its share of the time for compiling those schemas. You have two options: retry later, or reduce how many different schemas you send.